`POST /v1/organizations/tunnels/{tunnel_id}/certificates/{certificate_id}/archive` is the Archive Tunnel Certificate endpoint of the Claude Admin API. It archives one certificate that belongs to one MCP tunnel, with both identified in the URL path. The endpoint is in beta and is also deprecated: `/v1/tunnels` on the Claude API supersedes it, and it will be removed after a migration window. New integrations should be built on `/v1/tunnels` rather than on this organization-level route.